# Which Coralogix tools match the question? A guide by subject

The marketplace listing for the Coralogix plugin says that it lets Claude work with a team's logs, metrics and traces. Users explore and debug issues in natural language, and the listing names what that covers: running queries, inspecting incidents and alert details, and grounding answers in data the team already relies on. The guide below matches the subject of a question to the plugin tools named for it.

**If the question is about logs or traces,** the matching tools are `get_logs_v1` and `get_traces_v1`. A third tool in this group, `get_schemas_v1`, is named for schemas.

**If it concerns metrics,** three tools share the `metrics__` prefix. Their names refer to a list (`metrics__list_v1`), metric details (`metrics__metric_details_v1`) and a range query (`metrics__range_query_v1`).

**When an incident is the subject,** there is a pair to know: `list_incidents_v1` and `get_incident_details_v1`.

**For alerts,** the plugin has `get_alert_event_details_v1` and `manage_alerts`. Together with the two incident tools, these make four tools for incidents and alerts, the area that the listing describes as "inspect incidents and alert details."

**Parsing rules** have a tool of their own, `manage_parsing_rules`.

**Date and time** are the subject of `get_datetime`.

A request such as "Show me the details of this incident and the related logs" touches two of these subjects, incidents and logs. The tools named for them are `get_incident_details_v1` and `get_logs_v1`.